Two sign-in services both redirect back to Amara's research tool without saying who they are. Her first fix, refusing every such response, locked her lab out of one data server. She needs a rule that separates the cases.

Her tool is a Model Context Protocol (MCP) client using an HTTP-based transport, so the MCP authorization specification (version 2026-07-28) supplies the rule. The `iss` parameter identifies the issuer of an authorization response. When it is missing, the client's action depends on a field in the authorization server's metadata:

| `authorization_response_iss_parameter_supported` | `iss` in response | Client action |
| - | - | - |
| `true` | absent | Reject the response |
| `false` or absent | absent | Proceed |

A server that advertised support and then omitted `iss` gets its response rejected. With a server whose metadata says `false` or lacks the field, Amara's client continues the flow.